**One project, several Claude Code features**

A single project can have standards that always apply, expertise needed only for certain tasks, operations tied to events, work to delegate in isolation, and external tools to connect. Skills shouldn't be stretched to cover all five needs. A typical Claude Code setup might run several features together, assigning those needs, in order, to CLAUDE.md, skills, hooks, subagents, and MCP servers.